**Q: Does the Drafts plugin for Claude have anything for tidying up, like flagging a note, archiving it or throwing it out?**

A: It does. The Drafts plugin in the Claude marketplace is a Model Context Protocol (MCP) server that lets AI assistants interact with the Drafts app on macOS through AppleScript, and its tool list includes four tools in this area: `drafts_flag`, `drafts_archive`, `drafts_inbox` and `drafts_trash`. Each name is the `drafts_` prefix followed by a single word (flag, archive, inbox or trash). They sit in the same list as tools such as `drafts_search`, `drafts_update_draft` and `drafts_add_tags`, as part of the server's stated purpose of managing drafts, workspaces and tags programmatically.